**Q: Is Claude Managed Agents memory covered by ZDR? I assumed session transcripts vanish when the session finishes.**

In general it isn't covered. Managed Agents memory, the beta feature that uses memory stores to carry information across sessions, is not eligible for zero data retention (ZDR). There is one exception: self-hosted Managed Agents under Legacy ZDR.

The assumption about transcripts is mistaken too. A new session starts with a fresh context by default, but that describes what the agent knows, and it doesn't mean the old session's record was removed. Sessions are stateful resources, and their transcripts remain until you delete them.